**Q: A teammate built her own plugin in claude.ai, and another of ours syncs from a Git repo. Can I patch both from a script?**

Not with a version upload. In the Claude Enterprise Plugins API, `POST /v1/organizations/plugins/{plugin_id}/versions` accepts a plugin only when two conditions hold: the organization owns it, and it sits in a `manual` marketplace.

Your teammate's plugin is member-owned, so the request is refused with `403`. The other plugin belongs to a marketplace synchronized from Git, so the upload returns `400`. To update that one, change the files in its repository.

Ownership is visible on the plugin object: an organization-owned plugin has `"owner": { "type": "organization" }`. Its `marketplace_id` identifies the marketplace that holds it.